Is it a failure when an automated search hands back the setup it began with? A developer at a craft-supplies marketplace, whose seller-help agent already uses Claude Sonnet 5 with prompt caching, should plan for that outcome.

It happened in Anthropic's second tau2-bench retail search with the Claude API skill's `hillclimb` command. The start was Claude Sonnet 5 at default effort with caching on: $0.062 USD a task and 79.5% on the 57 held-out tasks. A cost candidate had to save 15% and pass at least 45 of 57 (78.9%). Effort at `low`, two prompt edits, and both together each scored 77.2% and saved 10% to 14%, missing both bars. After about 19 evaluation runs and $120 USD, the search kept nothing. From a similar starting point, the developer may spend the search budget and keep the current setup.